A platform engineer is writing a config validator so that teammates stop mistyping the list of who may invoke a tool. One pull request contains the bare string `"code_execution"`, and she needs the exact valid options.

The field is `allowed_callers`, an optional array on the web search, web fetch and tool search tools (BM25 and regex) in the Claude Messages API. It accepts four values:

- `"direct"`
- `"code_execution_20250825"`
- `"code_execution_20260120"`
- `"code_execution_20260521"`

Each code execution value carries a date suffix, so the undated string from the pull request is not among them. Because the field is an array, one tool definition can list more than one value:

```json
{
  "type": "web_search_20260318",
  "name": "web_search",
  "allowed_callers": ["direct", "code_execution_20260521"]
}
```

Her validator can apply the same four-value check to every one of these tools and should treat a missing field as valid.